**Q: A few teammates are moving their personal Claude accounts into our organization. Can I follow that through the API, and would it look like an account deletion?**

You can follow it in the Compliance API feed, `GET /v1/compliance/activities`, through three activity types. `account_migration_started` means a personal Claude account has begun migrating, and its data, including conversations, projects and files, is being moved from the member's personal account into the organization. `account_migration_completed` means the migration finished and the migrated data is now part of the organization. `account_migration_failed` means the migration did not complete.

Deletion has its own type with a different meaning: `account_deleted` records a self-service account deletion that the user initiated.